**Q: I'm new to this. I want to try Anthropic's single-agent-loop-kit on my router-and-subagents setup, but my test set is thin. Is there something that helps me put together an eval?**

There is. The kit's single-agent-loop skill hands that job to `/claude-api build-eval`, which the skill describes as the command that builds or adapts an eval set. An eval set here is the group of tasks the system is scored on. Because the command both builds and adapts, it applies whether you start with nothing or with evals you already have. The eval matters in this kit because every change, such as folding a subagent into the main agent, is measured against the same eval before and after.